`ResultMessage` is the final message of a Claude Agent SDK run, and the Python recipe "Build a scheduled repository reviewer" in the Claude Cookbook records each run's outcome from it. Six fields are read: `session_id`, `subtype`, `num_turns`, `total_cost_usd`, `permission_denials` and `structured_output`. Denials are stored as a count, with `or []` covering an absent value. The structured output becomes the payload only when it is a `dict`. Here `outcome` is the recipe's `RunOutcome` dataclass.

```python
case ResultMessage() as result:
    outcome.session_id = result.session_id
    outcome.subtype = result.subtype
    outcome.num_turns = result.num_turns
    outcome.total_cost_usd = result.total_cost_usd
    outcome.denials = len(result.permission_denials or [])
    if isinstance(result.structured_output, dict):
        outcome.payload = result.structured_output
```